**Q: `/design-sync` is showing me files it will replace or remove in the design system we moved over from standalone Claude Design. I can roll back if it goes wrong, right?**

No. You can't undo this sync's changes to the artifact, which is the claude.ai page your design system moved to. Confirm only if you don't need the current versions of the files Claude Code listed.

If you need them or aren't sure, decline. Open the artifact's link and select **Duplicate** in the title menu, which keeps a backup copy. Should **Duplicate** be unavailable to you, ask the owner to duplicate the artifact. With the backup made, run `/design-sync` again and confirm.